Someone who prefers to enable Claude Code's fast mode through configuration can add `"fastMode": true` to the user settings file, and a model with fast mode support then runs at the higher speed and higher per-token price. If the model is Fable 5.2 and nothing changes, that is expected: running `/fast` with Fable 5.2 as the active model is required before the setting has any effect. Google Cloud setups handle `fastMode` differently.